**An MCP server's failures should be deliberate**

A Model Context Protocol (MCP) server that handles valid requests well may still return errors that nobody intended when given invalid input, a prompt request lacking a required argument, or concurrent calls. Its error responses deserve the same scrutiny as its successes: each one should be something the developer chose. In the MCP Inspector's recommended four-step loop, this check belongs to step three, "Test the edges", ahead of locking the findings into CI with the Inspector's CLI.